A medical director at a drug sponsor has three trials of the same compound running, and she wants to know which group should look at safety across all of them at once. The NIH/FDA Phase 2 and 3 protocol template bundled with the clinical-trial-protocol skill in Anthropic's anthropics/healthcare GitHub repository names such a group: the safety assessment committee. It quotes page 4 of the FDA Draft Guidance for Industry "Safety Assessment for IND Safety Reporting," which describes "A group of individuals chosen by the sponsor to review safety information in a development program (i.e., across trials, INDs, and other sources) for IND safety reporting purposes." IND stands for Investigational New Drug application. The definition fits her case because the sponsor picks the members and their scope is the whole development program.